**Am I right that there's no `:master` scope listed for pulling poll results from a past Zoom meeting? I keep looking for one.**

Yes, that matches what the Zoom plugin's reference shows. In `granular-scopes.md`, the granular OAuth scopes file of the partner-built Zoom plugin in the anthropics/knowledge-work-plugins repository, "List past meeting's poll results" is paired with just two scopes: `meeting:read:list_poll_results` and `meeting:read:list_poll_results:admin`. It is the odd one out in the Polls table. Each of the other poll endpoints there (create, get, update, delete, list and batch creation) has a `:master` entry next to its unsuffixed and `:admin` forms, while the past poll results endpoint has none.